**Consistent figures across documents**

Dates as Month DD, YYYY, percentages to a single decimal (XX.X%), money as $X,XXX.XX and commas separating thousands: these four formats cover how values should look. Table alignment follows the type of content, with text on the left and numbers on the right. Claude gets these conventions from the data presentation rules of `applying-brand-guidelines`, an example custom skill in Anthropic's claude-cookbooks repository.